**Do I need a date on the model ID when I call Claude Opus 5.6 through Google Cloud? My old config has `@2025...` on the end of everything.**

No. On Claude Models on Google Cloud (Google managed), the offering Google operates as part of Agent Platform, Claude 4.6 and later models use IDs without a date. These are the Opus, Sonnet and Haiku IDs in that group:

- Opus: `claude-opus-5-6`, `claude-opus-5-5`, `claude-opus-5`, `claude-opus-4-8`, `claude-opus-4-7`, `claude-opus-4-6`
- Sonnet: `claude-sonnet-5-6`, `claude-sonnet-5-5`, `claude-sonnet-5`, `claude-sonnet-4-6`
- Haiku: `claude-haiku-5-5` (Claude Haiku 5.5)

For Claude Opus 5.6, pass `model="claude-opus-5-6"` to the Python `AnthropicVertex` client. Calls to that model also need a project with data sharing turned on, or with zero data retention approved for it. Without one of those, you get a 403 error.